**Reusing a meeting RTMS client for Zoom Video SDK sessions**

The WebSocket protocol that a Zoom RTMS client speaks for meetings also applies, unchanged, to Video SDK sessions once the client is connected. The differences come before that point. A General App in Zoom Marketplace will not do, because a Video SDK App is required, and the SDK Key/Secret takes the place of the OAuth Client ID/Secret for authentication. The RTMS webhooks reference in the Zoom plugin for Claude lists these as its Video SDK-specific considerations.